# Which MCP proposal is heard first

When two Model Context Protocol (MCP) proposals compete for a Core Maintainer meeting during the review window, one that is ready for formal review outranks a pre-review, even a roadmap-aligned one. If both are the same type, alignment with the roadmap decides. Should they match on that too, the older readiness date wins. Departures from this sequence are possible, but release managers must note why in the SEP review queue. These rules make up MCP's review scheduling.